A group's recent usage is what Claude draws on to propose the size of a shared monthly budget. The suggestion appears during setup of a pooled budget, the Enterprise feature in which a group receives one monthly amount that its members share. Anthropic described this setup behavior in the changelog entry titled "A team can now share one monthly budget."